`requireCoworkFullVmSandbox` is a setting in an organization's Claude Desktop configuration that affects Cowork sessions running on your machine in the Claude Desktop app. In such a session, Claude Code reads policy deployed to your device unless this setting is set. Separately, Claude Code in a local Cowork session doesn't fetch server-managed settings, the managed settings delivered from the claude.ai admin console.